**I have `ca.pem` from our security team and a cluster running self-hosted Claude Managed Agents. `server.trustedCA.configMapName` is unset in our values. Next move?**

Set `server.trustedCA.configMapName` to `cma-trusted-ca` in the server values file, and create a ConfigMap of that name from the certificate:

```bash
kubectl -n cma-server create configmap cma-trusted-ca --from-file=ca.pem
```

This gives the Kubernetes install your private certificate authority, which it needs for a Model Context Protocol (MCP) host whose certificate that authority signed. Once that is done, allow the MCP host in the settings file and apply the change.

The command fits only the unset case you describe. Where the value already names a ConfigMap, the certificate is added to that ConfigMap's `ca.pem`.